No stale total lingers when only part of an eval set is on display in the Claude API skill's hillclimb report. The renderer derives its aggregates from the example results as it draws the page, so the percentage and its counts describe exactly the rows being listed. That is why the `% (n/N)` value in `report.html` stays accurate after a split filter, such as `train`, or a tag filter is applied.